Lena wrote a subagent for Claude Code that generates reports, and she put the reporting server's definition in the subagent's own file. When the subagent runs a long export on her laptop, the call never turns into a server-run job.

She is after an MCP task, a long job that a Model Context Protocol (MCP) server runs itself. Outside the cloud, the caller matters. The call must come either from the main conversation or from a non-fork subagent that the main conversation started. The subagent route requires an interactive terminal session that fetches feature flags, on Claude Code v2.1.331 or later, and the server can't be one defined in the subagent's own file.

Lena should define the server elsewhere, for example with `claude mcp add`. The server must support tasks, and it still decides per call whether to start one.